# How to build the next message after Claude pauses, in Python

With async tools on the Claude API, Claude can end its turn while a custom tool call is still running, for instance to answer the user or to report on a different call. Such a pause is a normal step. No `wait` call is outstanding, so the application simply waits for a *late result* (output for a call that was earlier given a running result) or for the user. The model must support async tools, and the wait tool stays in `tools`.

**1. Inspect the response before storing it.** If `content` has no blocks, omit the response from `messages` and follow the separate procedure for a left-out response once a result is ready. Storing it isn't rejected by the API, but Claude might call `wait` next and never report the result.

**2. When the user writes, choose the message's contents.** This function assumes a non-empty response with no pending server tool or MCP connector call. `ready` is a list of `tool_result` blocks, and `user_blocks` holds the user's text.

```python
def next_content(ready, user_blocks, is_haiku_5_5):
    """Return (content to send now, user blocks to send later)."""
    if not ready:
        return user_blocks, []        # the call stays running
    if is_haiku_5_5:
        return ready, user_blocks     # text follows Claude's response
    return ready + user_blocks, []    # results before text
```

**3. Understand each branch.** With nothing ready, the user's message goes out as usual. With a result ready, `tool_result` blocks precede the text, in whatever order among themselves. Claude Haiku 5.5 gets its own branch because that model more often disregards a late result that shares a message with user text; the result goes in a request of its own, and the deferred text is sent after Claude responds.